`jti` is a claim in the agent identity token, the short-lived JWT that a self-hosted Claude Managed Agents server sends with an agent's MCP calls. The server signs a new token for each tool listing or tool call, yet a single listing or call can take several requests that all carry the same token. An MCP server or gateway receiving these tokens should therefore accept a `jti` that it has seen before.